A `resources` value of `"dynamic"` marks a skill that cannot be content-bound under SEP-2640, the Model Context Protocol (MCP) Skills Extension (created 2026-04-23, status Final). Content binding ties a persisted user approval to every `uri` and `digest` in a skill entry's `resources` set. For a `"dynamic"` skill, host applications MAY decline to load it, and they MUST NOT treat a persisted approval as covering whatever content the server currently serves.